Promptfoo is the subject of lessons 5 to 9 of Anthropic's prompt evaluations course in the anthropics/courses GitHub repository. Lesson 5 is "Promptfoo for evals: an introduction", where evals means evaluations of prompt quality. Lesson 6 is "Writing classification evals with promptfoo", lesson 7 is "Custom graders with promptfoo", lesson 8 is "Model-graded evals with promptfoo", and lesson 9 is "Custom model-graded evals with promptfoo".